A risk-minded analyst at a family office is asked what a company might be worth if things go poorly, and needs to know which assumptions to turn down. The dcf-model skill in Anthropic's financial-services GitHub repository uses a three-case framework for discounted cash flow (DCF) valuation: Bear, Base and Bull. The Bear case is the one that fits this question.

It sets five assumptions. Revenue growth is conservative, at the low end of the historical range. Margins compress or show no expansion. The WACC (weighted average cost of capital) is higher, reflecting an increase in the risk premium. The terminal growth rate is lower, and CapEx (capital expenditure) assumptions are higher. In the Excel model, entering 1 in the case selector cell picks this case, with 2 for Base and 3 for Bull.